A planner at a support center wants next period's predictions pulled out of Zoom and into her own spreadsheet. She first needs to see which predictions exist, and then to fetch the one for a particular team.

The Zoom Workforce Management API has two endpoints under its Forecasts tag, as listed in the Zoom plugin's reference in Anthropic's knowledge-work-plugins repository:

```
GET /workforce-management/forecasts
GET /workforce-management/forecasts/{forecastId}/scheduling-groups/{schedulingGroupId}
```

The first lists forecasts, and its operation ID, the identifier given to a call in Zoom's API description, is `Listforecasts`. The second gets a forecast for a scheduling group and has the operation ID `Getforecastofschedulinggroup`. That path holds two placeholders, so her script must supply both a `forecastId` and a `schedulingGroupId`. Both calls use GET and go to the base URL `https://api.zoom.us/v2`.